**Q: My MCP client starts `npm test` in the background through `claude mcp serve` and waits for the "finished" notification. It never comes. Am I missing a subscription?**

There's no notification to wait for. Claude Code doesn't tell your client when a background command ends, and it adds no closing line to the command's output file, so by default nothing marks the end.

Create your own marker by appending an `echo` of a fixed string to the `command` value:

```bash
npm test; echo DONE
```

Then check the output file, whose path arrives in the result's `backgroundOutputPath` field (Claude Code v2.1.295 or later). Once `DONE` appears in that file, the command has finished.